**How to set up the employment-legal plugin**

These steps prepare the Employment Counsel Plugin (`employment-legal`) from Anthropic's anthropics/claude-for-legal repository for its first use.

**1. Give the session research access.** By design, the plugin's skills contain no substantive legal rules. They do not hold salary thresholds, final-pay timing, release consideration periods, the enforceability of restrictive covenants or country-specific employment frameworks. Any rule that depends on jurisdiction is researched and cited when the review happens. Make sure the session can reach your research tools, for example web search, internal legal research integrations or team reference materials.

**2. Arrange outside counsel.** The README counts outside counsel among the prerequisites. It says that on any close call or new jurisdiction, no country-specific or jurisdiction-specific legal advice is produced without outside counsel engagement.

**3. Protect the data directory.** The leave register, investigation logs and expansion trackers are written to this location:

```
~/.claude/plugins/config/claude-for-legal/employment-legal/
```

The path is version-independent, so it survives plugin updates. The files hold privileged and sensitive personnel information, so back the directory up and control who can access it.

**4. Run the cold-start interview.** This is the plugin's first-run setup:

```
/employment-legal:cold-start-interview
```

The interview asks which states and countries you have employees in. It also reads your handbook and three recent termination memos, so have those ready. From this material it builds a jurisdiction-aware escalation table.

**5. Note where the configuration lives.** It is saved inside the same directory and also survives plugin updates:

```
~/.claude/plugins/config/claude-for-legal/employment-legal/CLAUDE.md
```